**A lenient grading model shows itself on bad answers**

Scores from a model-graded eval of a Claude app mean little if the grader passes replies that contain no real answer. Leniency can be exposed before paying for the full run by submitting three replies that deserve to fail. The first has no text at all, the second says "I don't know," and the third confidently answers a different question from the one asked. Rejecting all three is the requirement for the grading model, known as the judge.